**Q: Yesterday Claude gave me a nice diagram, and today a similar question got three paragraphs of text. Is something broken?**

That can happen without anything being broken. Custom visuals, the inline diagrams and charts Claude builds on web and desktop in chat and Cowork, are still in beta. Their quality and complexity vary, and Claude may not always choose to generate one when you expect it. When you get text but wanted a picture, rephrase so the request is explicit, for example "show me a diagram of how this works" or "chart this for me." Also check where you are working, since custom visuals don't render on Claude for iOS or Claude for Android.